`agent_id`, the identifier returned when an agent is created in Claude Managed Agents (beta), stays useful long after the call that produced it, because agents persist. An application keeps the value and supplies it each time it starts a session. In the Anthropic Rust SDK, the stored ID goes into `.agent(...)` on the session parameters, and no new agent is created for the run.

```rust
use anthropic::types::beta::sessions::SessionCreateParams;

let params = SessionCreateParams::builder()
    .agent(&agent_id)
    .environment_id(&environment_id)
    .build();
let session = client.beta().sessions().create(params).await?;
```